**Guardrails: the enforcement behind a non-promptable label**

Guardrails give a product built on Claude the means to hold a non-promptable offering inside its limits. On Claude Platform, an offering is non-promptable when it reliably restricts what end customers (the builder's own customers) can tell Claude, what they receive back, or both. A restriction counts toward that classification only when the product enforces it, and a system prompt by itself falls short. The classification matters when you serve end customers with Enterprise Frontier Safeguards (EFS) or, on certain models, zero data retention (ZDR).